**What does the law-student plugin say at the very end of setup, once my profile has been written?**

The cold-start-interview skill in the law-student plugin, part of Anthropic's claude-for-legal GitHub repository, instructs Claude to close with a note headed "Your practice profile learns." The practice profile is the configuration file that the setup interview produces about you, covering your classes, bar jurisdiction and learning style. Claude is told to give this note after writing the profile. Its main message is that the profile "gets better as you use the plugins." The note then lists ways to adjust it: tuning a position when an output feels off, asking for a change in plain words, re-running part of the interview, or editing the file yourself.